A short personal task list runs through the whole AI Capabilities and Limitations course on Claude Academy: each lesson comes back to it, and all later exercises build on it. It holds four to six tasks done with AI over the past two weeks, or, for people with little AI use so far, tasks they want to try with AI. The list is created in the opening exercise, "Mapping Your Current AI Use".